**Q: My impression is that Tabnine only uses Claude to suggest new code as you type. Is that the whole story?**

No, the scope is wider than that. Anthropic's case study on Tabnine, an AI coding assistant, credits Claude's versatility with letting Tabnine support developers across various aspects of the software development lifecycle. One part is comprehension: Tabnine helps developers understand the codebase they are working with. Another part is tedious work, where the case study lists test generation, refactoring (restructuring existing code), and migrating code to new versions or languages. Suggestions and code generation are part of the product too, but they sit beside these other tasks.